# Checklist: writing your own poller loop for managed-agents sessions

Iterating `client.beta.environments.work.poller({ environmentId, environmentKey })` in the Anthropic TypeScript SDK (beta) leaves two ways to serve each claimed work item in a self-hosted environment.

## Option A: hand the item to the worker

- [ ] Pass the values explicitly, since the work object is in hand:

```ts
await client.beta.environments.work.worker({ workdir: '/workspace', tools }).handleItem({
  workId: work.id,
  environmentId: work.environment_id,
  sessionId: work.data.id,
  environmentKey: process.env.ANTHROPIC_ENVIRONMENT_KEY!,
  workSecret: work.secret ?? undefined,
});
```

- [ ] Iterate the poller with `autoStop: false`, because `handleItem` stops the item itself.

## Option B: run the session tool runner yourself

- [ ] Build `sessionClient = client.withOptions({ authToken: environmentKey })`. The environment key authenticates the per-session calls as well.
- [ ] Skip items where `work.data.type !== 'session'`.
- [ ] Create an `AgentToolContext`, such as `{ workdir: '/workspace', client, sessionId: work.data.id }`.
- [ ] Await `setupSkills(ctx)` from the Node-only module `@anthropic-ai/sdk/tools/agent-toolset/node`. The session's skills are downloaded into `{workdir}/skills/<name>/`, and the call resolves to a cleanup function.
- [ ] Iterate the runner, reading `name` and `isError` from each yielded call.
- [ ] Await the cleanup function in `finally`, after the runner loop.

```ts
const cleanupSkills = await setupSkills(ctx);
try {
  for await (const call of sessionClient.beta.sessions.events.toolRunner(work.data.id, {
    tools: betaAgentToolset20260401(ctx),
  })) {
    console.log(call.name, call.isError);
  }
} finally {
  await cleanupSkills();
}
```

- [ ] Remember that the session tool runner sends no heartbeats for the work item, whereas the worker does.
- [ ] Run `betaAgentToolset20260401` inside a container or other isolation boundary you control, because it executes shell and file operations directly on the host.